Most calls to Claude from a hotel concierge kiosk can take up to 20 seconds, but the greeting line should give up sooner. The Ruby developer has been wrapping each call in a homemade stopwatch.

The Anthropic Ruby SDK has a `timeout` option, given in seconds, that replaces it. On the client it becomes the default for all requests, and in `request_options` it applies to one request.

```ruby
anthropic = Anthropic::Client.new(timeout: 20)

anthropic.messages.create(
  max_tokens: 1024,
  messages: [{role: "user", content: "Greet a guest in one line."}],
  model: :"claude-opus-5-6",
  request_options: {timeout: 5}
)
```

Streams are affected too. A `timeout` set in either place ends any stream that runs longer than that value, so a city guide streamed through this client would be cut off after 20 seconds. On timeout the SDK raises `Anthropic::Errors::APITimeoutError`, and requests that time out are retried by default.